Between 5 and 20 numbered ideas, scaled to how complex a document section is, give the user candidate content to choose from. Claude is told to search in two places: previously shared context that might have been forgotten, and considerations or angles that haven't come up yet. The list closes with an offer to produce further options. These are the instructions for the Brainstorming step in Stage 2 of the doc-coauthoring skill in Anthropic's anthropics/skills GitHub repository.